**Q: What does Anthropic's initiating-coverage report template mean by an "orphaned" section?**

It means a section header standing alone, or a single chart or table on its own page. The template, `report-template.md` in the equity-research plugin of Anthropic's anthropics/financial-services repository, says this should never appear in the report. Its rule is headed "NO ORPHANED SECTIONS", and the remedy is always to combine elements.

The example it gives concerns the "Financial Snapshot". Putting that snapshot on page 6 by itself is what the template says not to do; the snapshot should be integrated with the surrounding content instead.